`.claude/worktrees/` is where Claude Code places the isolated git worktrees of background sessions. A session dispatched from agent view (research preview) or started with `claude --bg` begins in your working directory. Before it edits files, Claude moves it into a worktree under that directory, except in the cases where isolation is skipped or has been turned off. Parallel sessions can therefore read the same checkout while each writes to its own. After the move, Claude Code enforces worktree isolation for the session and for any subagents it spawns.